`allow_fork_prs` is the Claude Code Action input that controls whether the action handles pull requests coming from forks. Unless it is `true`, Claude Code Action (`anthropics/claude-code-action@v1`) skips such pull requests. The custom automations documentation states this rule alongside its example of reviewing PRs from specific authors and external contributors.

```yaml
- uses: anthropics/claude-code-action@v1
  with:
    prompt: "Review this PR for performance issues"
    allow_fork_prs: true
    anthropic_api_key: ${{ secrets.ANTHROPIC_API_KEY }}
```